**Scope and support check of `system.message`**

`system.message` is a Claude Managed Agents (beta) event with two properties worth keeping apart. The first is its reach: the context it appends is system-level, and it covers the current turn as well as the turns that follow. The second is its eligibility: the platform decides whether the event is supported by looking at the agent's primary model alone. No other model enters into that check, so an agent whose primary model is Claude Sonnet 5 cannot use the event.